**Q: We'd like Claude Desktop on 3P users to sign in against our own API's app registration, so our gateway can apply policy by app role. Can the Microsoft Foundry provider do that if I set the base URL?**

The Microsoft Foundry provider is the wrong fit for that design. With `inferenceFoundryBaseUrl` set and in-app sign-in, the app still sends your gateway an Entra ID token issued for the Azure Cognitive Services audience, the same token it would send to Foundry. To have users sign in against your own API's app registration, for example to map app roles to gateway policy, configure Claude Desktop on 3P with the gateway provider and use that provider's Entra ID sign-in.